**`platform-efs-attestation-2026-11-05`**

`platform-efs-attestation-2026-11-05` is the beta value that the Claude API's Download Eligibility List endpoint requires. The endpoint, which downloads the file of one eligibility list version, is in beta, so every request must send this value in the `anthropic-beta` header. In curl, the header looks like this:

```bash
-H 'anthropic-beta: platform-efs-attestation-2026-11-05'
```

Only platforms that Anthropic has approved for this can call the endpoint.